Marek has spent years working with Zoom's Meeting SDK, and his team has just moved him to a Windows project on the Zoom Video SDK. He reaches for his usual starting object and his usual way of getting at audio, and neither name matches.

The singleton hierarchy guide for the Video SDK on Windows, part of the partner-built Zoom plugin in the anthropics/knowledge-work-plugins repository, sets the two side by side. The Meeting SDK's root object is `IMeetingService`, and its features are reached through controllers, such as `GetMeetingAudioController()`. The Video SDK's root object is `IZoomVideoSDK`, and its features are reached through helpers, such as `getAudioHelper()`.

So Marek starts from the `IZoomVideoSDK` pointer and asks it for the helper:

```cpp
sdk->getAudioHelper()->startAudio();
```